The anthropics/claude-code-playground pre-flight checklist, `_template/PREFLIGHT.md`, has an item that applies when an entry publishes a session transcript. The transcript must have been read end to end and checked against the items listed earlier in the checklist. Those earlier items include the bans on secrets, internal links, customer data and unreleased models or features.